**Path variables in plugin MCP and LSP server configs**

`${CLAUDE_PLUGIN_ROOT}`, `${CLAUDE_PLUGIN_DATA}`, and `${CLAUDE_PROJECT_DIR}` point to a Claude Code plugin's installed version, its data directory, and the project root. Which fields resolve them depends on the server type:

- MCP `stdio` servers: `command`, `args`, `env`
- LSP servers: `command`, `args`, `env`, `workspaceFolder`
- MCP `http`, `sse`, and `ws` servers: `url`, `headers`, `headersHelper`

Processes for MCP `stdio` servers and LSP servers additionally receive `CLAUDE_PLUGIN_ROOT`, `CLAUDE_PLUGIN_DATA`, and `CLAUDE_PROJECT_DIR` as environment variables. That export doesn't apply to the `http`, `sse`, and `ws` server types.